A technician inherits a script that estimates cell mixtures on tissue slides, assigns its output to a single variable, and cannot find the results. The script calls `deconvolve_spatial`, the DestVI pipeline in the scvi-tools skill's spatial reference within Anthropic's Bio-Research plugin (anthropics/knowledge-work-plugins). That function returns three objects: the annotated spatial AnnData, the CondSCVI reference model and the DestVI spatial model, so he unpacks all three. The results live in `adata_spatial.obs`, which gains a `prop_{cell type}` column for each cell type in the single-cell reference and a `dominant_type` column naming the highest-proportion type per spot.

```python
adata_spatial, ref_model, spatial_model = deconvolve_spatial(
    adata_spatial,
    adata_sc,
    cell_type_key="cell_type"
)

sq.pl.spatial_scatter(
    adata_spatial,
    color=['dominant_type', 'prop_T_cell', 'prop_Tumor'],
    ncols=3
)
```